Giving Claude Sonnet 5.6 computer use takes a toolset rather than one of the older tool versions, all of which produce a 400 error on this model. Teams upgrading from Claude Sonnet 5.5 or Claude Haiku 5.5 run into this on Amazon Bedrock, where their current model still takes `computer_20251124`. The identifier that Claude Sonnet 5.6 works with is `computer_toolset_20260801`.